**The reminder we received has an `rvn_` ID. Should our reply file use that ID so Anthropic can match it up?**

No, use the Safety Case's ID. In Enterprise Frontier Safeguards (beta), `rvn_` identifies a Safety Notice, while a response file answers a Safety Case and takes the case's `id`, which starts with `rvc_`. The file is how your team responds without the Safety Cases API. Write it to your Case bucket:

```
review-responses/<case_id>.json
```

In Google Cloud Storage, your Anthropic organization ID comes first:

```
<organization ID>/review-responses/<case_id>.json
```

The `case_id` field inside must repeat the ID in the file name, so `rvc_01Hq3Zt8KpWv5NcR2yLbXs7D.json` contains `"case_id": "rvc_01Hq3Zt8KpWv5NcR2yLbXs7D"`. A mismatch breaks the validity rules, and Anthropic doesn't tell you when a file is invalid.